**Code review: a Files API helper in Go**

A pull request added a helper that uploads documents to the Claude Files API with the Anthropic Go SDK. The reviewer left three comments on the first draft.

*On the method name.* The draft tried to upload through a method called `New`, and the author asked whether `Create` was the right name. Neither is. The upload method is `client.Files.Upload`, and its params struct is `anthropic.FileUploadParams`.

*On the beta header.* The draft sent `files-api-2025-04-14`, copied from an older service. That string is the beta header from the period before the Files API left beta. Current code calls `client.Files` without it, which needs Go SDK 1.65.0 or later, so the reviewer asked the author to check the module version and drop the header. The header also changes responses: a request that sends it gets the file's expiry, `ExpiresAt` in Go, back only when an expiry is set.

*On the file argument.* The draft passed the opened file directly. The `File` field does take any `io.Reader`, but the reviewer suggested `anthropic.File`, which supplies a filename and content type for the multipart encoding.

The revised upload read:

```go
f, _ := os.Open("./upload_me.txt")
defer f.Close()

meta, err := client.Files.Upload(ctx, anthropic.FileUploadParams{
    File: anthropic.File(f, "upload_me.txt", "text/plain"),
})
```

The reviewer approved this version and opened a follow-up ticket to migrate the older service off `files-api-2025-04-14` as well.